Claude Code, claude.ai, Claude Managed Agents, and the Claude Agent SDK shield their users from one breaking change in Claude Fable 5.2 and Claude Mythos 5.2. When one of them builds the requests, nothing changes under the prefix check, the test of whether content before a thinking block was edited. Code of your own is different. If it alters the system prompt, tools, or history, test it before switching from Claude Fable 5.1 or Claude Mythos 5.1, because a failed check returns a 400 error.